`background_library_content` is the scope resource for Zoom Rooms background image library content in the Zoom plugin's granular OAuth scopes reference, and each kind of change to that content has its own scope. Adding content uses the `write` scope, updating it uses the `update` scope and deleting it uses the `delete` scope, each ending in `:admin`.

```
zoom_rooms:write:background_library_content:admin
zoom_rooms:update:background_library_content:admin
zoom_rooms:delete:background_library_content:admin
```